Strangers' workflows could exchange their tokens under your rule if the issuer serves many customers, as a hosted CI service's does, and the rule names nothing that belongs to you. Every Claude API federation rule on such an issuer must name your organization, project or repository on that platform. The API refuses rules lacking this on certain shared issuers, GitHub Actions and GitLab.com among them, but that safeguard isn't something to rely on elsewhere. On GitHub Actions, the claim that does the job is `repository_id`.